`user.define_outcome`, the Claude Managed Agents (beta) event that pairs a task with a grading rubric, suits a session whose job is one deliverable. Artifacts, reports, pull requests and datasets all qualify. A request that turns into a deliverable of its own, such as one PR per issue, also gets an outcome in its session. Replies and short answers do not get one; plain `user.message` covers them.